**`--approve-harness`: accepting the harness as it stands**

`--approve-harness` is passed to the eval runner of `/claude-api hillclimb` by the user to accept the current state of the harness files, which are the runner script, grader and other executed files recorded in `_state.json.harness_paths`. Later runs are compared with that accepted state, and a change to a listed file blocks the start. The flag exists so that an unreviewed edit shows up as a stopped round and not as a silently different eval of the Claude app.